Subagents in a Claude Managed Agents (beta) multiagent session each run in a separate thread, an event stream with its own conversation history and tools taken from that agent's own config. A subagent therefore cannot see what the user and the coordinator have said to each other, and it does not get the coordinator's tools. What the threads do have in common is the container's filesystem. Designs should not assume any shared context beyond that.